**Exact key names for `_meta` in an MCP tool call? Is plain `protocolVersion` fine?**

The keys in the example `tools/call` request for Model Context Protocol (MCP) version 2026-07-28 all carry the prefix `io.modelcontextprotocol/`, so write them in full. There are three, placed in `params._meta`:

```json
"_meta": {
  "io.modelcontextprotocol/protocolVersion": "2026-07-28",
  "io.modelcontextprotocol/clientInfo": {
    "name": "example-client",
    "version": "1.0.0"
  },
  "io.modelcontextprotocol/clientCapabilities": { "elicitation": {} }
}
```

The first key gives the protocol version, the second holds the client's name and version, and the third lists client capabilities, here `elicitation`. Protocol version and client capabilities travel in `_meta` on every request in this version.